**No setup needed when you start a fresh thread**

When a member opens a new thread and asks Claude about a shared document or today's calendar events, nothing has to be enabled inside that thread first. This holds in channels where an admin's Claude Tag Google connector for Drive, Calendar, or Gmail is on, because new threads take up the connector on their own. The automatic pickup covers new threads; an older conversation calls for naming the service in the request.